**Processing a whole evaluation dataset**

Getting one list that covers every test case in a dataset requires only a `for` loop around the code that handles a single case. Starting from an empty `results` list, the loop passes each test case to `run_test_case`, which prompts Claude and scores the reply, and stores what comes back. In Claude Academy's "Claude with Amazon Bedrock" course, this top-level Python function of the evaluation pipeline is called `run_eval`.

```python
def run_eval(dataset):
    """Loads the dataset and calls run_test_case with each case"""
    results = []

    for test_case in dataset:
        result = run_test_case(test_case)
        results.append(result)

    return results
```